**A teammate changed something in the Claude Console yesterday. Cloud Audit Logs shows that she opened it, then nothing. Is our logging broken? We use Claude Models on Google Cloud (Anthropic managed).**

What you describe matches a known limit. For Claude Models on Google Cloud (Anthropic managed), Cloud Audit Logs shows when someone opens the Claude Console, and that event lands in the Admin Activity logs. The logs can miss what happens afterward, since they cover only requests that pass through the `claude.googleapis.com` service.

To record changes made in the Claude Console, turn on the Compliance API and read its Activity Feed.